**Async tools in Claude Managed Agents, shown with a deploy**

Async tools are a beta capability of Claude Managed Agents that allows a client to send the agent messages while a slow custom tool is still running. The Python tutorial client demonstrates this with `deploy`. Once the call's event arrives, it launches the tool on a thread and immediately requests a release note:

```python
threading.Thread(target=deploy, args=(event.id, event.input)).start()
send_message("While that runs, draft the release note.")
```

Here `send_message` is a helper that sends a `user.message` event. The `deploy` function reports the result to the session when it is ready.